Kofi, a conference speaker, has to hand the organizers a file that will run on the venue's laptop. He built his talk in Claude Slides, which creates decks in a conversation with Claude, and he cares about the transitions between slides. His first attempt, a PowerPoint download, lost them, because slide transitions are left out of that format.

The format he needs is Web page (.html). He opens the deck, chooses Download and selects it. The resulting file plays in a browser the way Present does, Present being the mode that plays a deck full screen inside Claude, and it keeps the slide transitions. Kofi sends the .html file to the organizers, who open it in the laptop's browser.